**Account lookup by `sub`**

Account lookup in Sign in with Claude (beta) uses the ID token's `sub` claim as its key, not the email address. If an account already has that `sub`, the app starts its own session for the user and is done. The claim suits this purpose because it stays the same every time a person signs in to one OAuth app. It doesn't carry over between apps: each receives a different `sub` for that person, and this includes a developer's own test and production apps.